Building a status map of Claude Message Batches takes an identifier and a state for each one, across every page of the listing. Both are attributes of the batches that the Anthropic Python SDK yields: `id` and `processing_status`. Passing `limit=20` does not confine the loop to page one, as iteration continues through the remaining pages. The call to loop over is `client.messages.batches.list(limit=20)`.

```python
status_by_id = {}
for batch in client.messages.batches.list(limit=20):
    status_by_id[batch.id] = batch.processing_status
```